A mobile developer inherits an app that embeds Zoom video sessions through React Native. She follows the documentation closely, yet a call that matches the docs behaves differently in her build, and she can't tell which piece to trust.

The Zoom plugin, a partner-built Claude plugin in Anthropic's knowledge-work-plugins GitHub repository, addresses this in its Video SDK skill. Its React Native troubleshooting guide on version drift warns that three things may drift independently of one another: the React Native wrapper, the native Zoom Video SDKs, and the documentation. Any one of them can change without the other two changing with it.

For her, that means the docs alone can't settle what her installed code does. The guide's upgrade checklist starts by comparing the wrapper package version and its exported type signatures, then re-checks join config and property names and enum constants.